An exit assumption such as 7.0x can be compared with what recent deals achieved, not only with public trading multiples. A user might ask Claude for healthcare SaaS exit transactions from the last 18 months and the multiples they reached. The feature suited to this is Research, which searches multiple sources for current transaction data and returns a thorough report with verified citations after a few minutes. Enabling financial data connectors also lets Claude check internal knowledge against external market data.